Anyone who knows the endpoint host of Claude Platform on AWS already knows the name to sign with. The URL pattern is `https://aws-external-anthropic.{region}.api.aws/v1/...`, and the AWS region fills the `{region}` slot. Take the host's first part, the text before the region, and you have the SigV4 service name that the platform's signed requests carry. In both positions the identifier is spelled the same way: `aws-external-anthropic`.